**Choosing a `jwks` mode for a Claude API federation issuer**

A federation issuer is an external OIDC identity provider that an organization registers through `POST /v1/organizations/federation_issuers` for workload identity federation. Anthropic verifies the signatures on the provider's JWTs, so it needs the provider's signing keys. The `jwks` object decides where those keys come from, and its `type` takes one of three values.

**Choose `discovery` when the provider publishes an OIDC discovery document.** This is also what you get by omitting `jwks`. Without a `discovery_base`, Anthropic fetches the discovery document from the issuer URL, which therefore must be publicly reachable over HTTPS. Set `discovery_base` when the discovery URL differs from `issuer_url`. The optional `ca_cert_pem` supplies a custom CA in PEM format, up to 8192 characters, for TLS verification of the JWKS (JSON Web Key Set) fetch.

**Choose `explicit_url` when the keys live at one fixed endpoint.** The `url` field is required and names that JWKS endpoint. An optional `ca_cert_pem` is accepted here as well.

**Choose `inline` when you want to supply the keys yourself.** The required `keys` array holds at least one JWK object, and no network fetch takes place.

An issuer URL that cannot be reached from the public internet rules out `discovery` without a `discovery_base`, but it is no obstacle for the other two modes. With `explicit_url` and `inline`, Anthropic never fetches the issuer URL and only compares it with the JWT's `iss` claim.

The choice also affects monitoring. The issuer's `poll_status` field reports Anthropic's JWKS polling, and it is typically null for inline-key issuers because they are not polled.